**Who supplies what: a responsibility map for code in a self-hosted sandbox**

Suppose each Claude Managed Agents session (beta on the Claude API and Claude Platform on AWS) should work on one particular revision of a GitHub repository. Sandboxes are self-hosted, and a spawn script or `--on-work` handler, which is your code for launching a sandbox once work is claimed, starts one per session. The table shows where each piece comes from.

| Piece | Supplied by | Notes |
| --- | --- | --- |
| The choice of revision | The code that creates the session | Stored as a commit SHA in the session's `metadata` |
| The session ID | The claimed work item | Metadata isn't included alongside it |
| The commit SHA at launch time | `GET /v1/sessions/{session_id}` | Returns the session with its `metadata` |
| The repository files | Your spawn script or handler | Anthropic doesn't mount GitHub repositories into self-hosted sandboxes |
| The destination | The sandbox's working directory | Filled before any tool runs |

The second and third rows depend on each other. A handler that inspects only the work item learns which session it is serving and nothing about the commit. The ID is still enough to proceed: it completes the `{session_id}` part of the path, and the response to that request contains the reference. Skipping the retrieval leaves the handler with no SHA to act on.

The last two rows also belong to you. Once the SHA is known, your code puts the files for that commit into the working directory, and it finishes doing so before the first tool executes.